**`blockMs` and the 999ms long-poll**

`blockMs` (Python: `block_ms`; Go: `BlockMs`) is the number of milliseconds that one poll of a self-hosted work queue waits for work before it returns. It is a work poller option in Claude Managed Agents (beta). Numeric values must fall between 1 and 999, and the default is a 999ms long-poll. The value covers a single poll only, because the helper issues the next poll automatically.